The Claude Files API, which stores uploaded files so that messages can refer to them by ID, is out of beta. In the Anthropic PHP SDK its calls are made on `$client->files`, and no beta header accompanies them. One condition applies: the installed SDK has to be 0.43.0 or a newer version.

```php
use Anthropic\Core\FileParam;

$file = $client->files->upload(
    file: FileParam::fromResource(fopen('upload_me.txt', 'r'), contentType: 'text/plain'),
);
```